**Can I assume compaction works on any Claude model with no extra setup?**

You can't. Compaction on the Claude API is limited to supported models, and it uses beta headers, so both your model choice and your request headers matter. It also has a trigger config, the configuration for triggering compaction. Before you rely on the feature, confirm that your model is on the supported list, find the beta header that applies, and decide on your trigger config. The Compaction documentation page on platform.claude.com covers those three items, every way that compaction can be triggered, and streaming with compaction.